A backend engineer notices that her Node.js service asks Zoom for a fresh token before every single call. She wants to keep a token around, but not send one that is about to run out.

The Zoom plugin's Authentication Guide, in Anthropic's `knowledge-work-plugins` repository, handles this in a `ZoomAuth` class built on axios for Server-to-Server OAuth. Its `getAccessToken()` method first checks the cache:

```javascript
if (this.token && this.tokenExpiry > Date.now() + 60000) {
  return this.token;
}
```

The cached token is reused only while more than 60 seconds (60000 milliseconds) remain; otherwise the method requests a new one. After a request it stores the token and converts `expires_in` from seconds to a millisecond timestamp:

```javascript
this.token = response.data.access_token;
this.tokenExpiry = Date.now() + (response.data.expires_in * 1000);
```